**The `target` object in a Get Federation Rule response**

`target` is part of the federation rule returned by the Claude API's Get Federation Rule endpoint, and a federation rule mints its OAuth access token for the resolved target. In the endpoint's example response, `target` refers to a service account:

```json
"target": {
  "service_account_id": "svac_01SDCCSbTxrXDpWc1phhtcfK",
  "type": "service_account",
  "service_account_name": "service_account_name"
}
```

Its `type` is `"service_account"`, its `service_account_id` starts with `svac_`, and `service_account_name` accompanies the ID.